People testing Amara's prototype complain that the screen looks frozen while the agent works, and they cannot tell when it has finished or failed. She is a UX engineer building on a sample chat project and wants signals she can turn into status indicators.

The Simple Chat App demo in anthropics/claude-agent-sdk-demos reports agent activity from server to client over WebSocket with three messages:

```
{ type: "tool_use", toolName: string, toolInput: {...} }
{ type: "result", success: boolean }
{ type: "error", error: string }
```

`tool_use` arrives when a tool is being used, naming it in `toolName` and giving its input in `toolInput`. `result` signals that the query is complete, with a boolean `success` field. `error` is sent when an error occurs and holds a string in `error`.

Amara can show the tool name during work, clear her indicator on `result`, and display the `error` text.